Message threads and preserved thinking are the two reasons not to edit what the Claude SDK tool runner (beta) has already sent. The runner uses a message thread by default where threads are available, and a thread doesn't permit edits to the system prompt, the tools or the fixed parameters. Creating the runner without a thread removes that limit. Separately, on models with preserved thinking, changing the system prompt, the tools or an earlier message invalidates the thinking blocks that come after the change.